An accounting software team improved their invoice-checking helper agent last week, yet the lead agent that hands it work still uses the old version. The tech lead wants to know why.

In Claude Managed Agents, the lead is a coordinator, declared on the agent with a `multiagent` block that lists its roster:

```
multiagent:{type:"coordinator", agents:[…]}
```

Roster entries take four forms:

- `{type:"agent",id}` uses the latest version at create time.
- `{type:"agent",id,version}` pins a version.
- `{type:"self"}` lets the coordinator spawn copies of itself.
- `{type:"advisor", model:"<model id>"}` adds an advisor model.

The roster is snapshotted when the coordinator is created or updated. An unpinned entry therefore does not follow later releases of the sub-agent. To pick up the newer invoice checker, the team must update the coordinator.